**Java v3, agent message event: no `type()` method. How do I read the field, and what do I compare it with?**

Call `_type()`, which returns a `com.anthropic.core.JsonValue`, and compare it with a `JsonValue` made from the string:

```java
// Before
if (message.type().equals(BetaManagedAgentsAgentMessageEvent.Type.AGENT_MESSAGE)) {}

// After
if (message._type().equals(JsonValue.from("agent.message"))) {}
```

Anthropic's Java SDK v3, which uses Claude API version `2026-10-21`, drops `type()` on classes whose required `type` has only one possible value, along with the single-member enum behind it. If your goal is to find out which variant of a beta Managed Agents union you received, the union's `is*()` and `as*()` methods and its visitor are unchanged, so keep using them.